Jonas read the summary Claude wrote of his real-estate agent's long conversation and spotted wording he wanted to tighten. He edited the text, put it back in the history, and the Claude API rejected his next request.

The summary came from server-side compaction, a beta feature (header `compact-2026-09-04`) that replaces older messages with a compaction block holding a plain-text summary. The text is readable, but the block includes a signature, so the API rejects a block that was changed. It has to be sent back exactly as it came.

The fix is to pass the response content through untouched. In Python, with `summary` as the response to the summary request:

```python
history = [
    {"role": "assistant", "content": summary.content},  # the block, as it came
    {"role": "user", "content": "Keep going with the task."},
]
```